Standard Webhooks is the external community specification that SEP-3415, the Model Context Protocol (MCP) Events Extension proposal (created 2026-10-05, status Final), adopts as a profile for webhook delivery. The profile covers the `webhook-id`, `webhook-timestamp` and `webhook-signature` headers, `v1,` HMAC signatures, `whsec_` secrets and multi-signature rotation. Adopting it brings off-the-shelf verifier libraries in most languages and a defined asymmetric signing path, `v1a,`. The cost is a dependency on a specification maintained outside MCP, which the proposal accepts because that specification is small, stable and pinnable.